**Following one view from an Anthropic tool to your feed**

Suppose an Anthropic reviewer opens a retained prompt that your application sent through the Claude Messages API. Access Transparency is enabled for your organization, and the prompt counts as covered content, meaning prompt and response content that falls inside the feature's scope. The record of that view passes through four stages.

1. **The tool reports the view.** Anthropic's internal tooling that can reach covered content is instrumented. Each time a person views the content, the tool emits an event.
2. **The event becomes an activity.** Its type is `anthropic_access`, and one is written for every manual view. The type always means that an Anthropic employee looked at the content. Automated processing never produces it.
3. **The activity lands in the Activity Feed.** This is the Compliance API feed that your organization already reads. Your current Compliance Access Key works, and no new endpoint or credential is involved. Audit, export and SIEM (security information and event management) integrations built on the Compliance API still apply. If the Compliance API is off for your organization, turn it on and create a key in order to read the events.
4. **The event is committed to the transparency log.** This log is in beta. It is an append-only, signed record, and you can verify it independently of Anthropic's serving systems, which is what makes events tamper-evident.

Stage four has a timing condition. The log receives only events recorded after your organization's log is created. A view recorded before that point goes through the first three stages but is not committed to the log.